After his company switched off extra usage for Claude, an operations lead wonders whether the company-wide spending cap he configured has been wiped and must be entered again later. It has been kept. In the Claude platform's organization API, a configured cap is a `SpendLimit` object, and its read-only `is_enabled` field reports this state.

On an `organization` limit, `is_enabled` is `false` when extra usage is switched off for that organization. The `amount` is retained and applies again once extra usage is switched back on:

```json
{
  "amount": "50000",
  "currency": "USD",
  "is_enabled": false
}
```

In this example the $500.00 cap (the amount is in cents) returns to force when extra usage comes back. For every limit other than the `organization` limit, `is_enabled` is always `true`.